Running a developer's full app inside Claude became possible in public preview on November 10, 2026. Anthropic enabled it by adding embedded sites and by widening Claude's support for a Model Context Protocol extension to include features such as app tools. Before then, apps built on that extension had mostly shown up in Claude as interactive views within the conversation. The extension is MCP Apps, through which an MCP server supplies its own interface to AI applications.